The Euromonitor Passport connector for Claude has two requirements. The first is an active Euromonitor Passport subscription that covers the industries and geographies the user intends to query. The second is conditional: approval from the Claude workspace administrator to enable the connector, needed if the organization's policies require it.